Caleb, a backend developer at a property management company, maintains the small service that hands configuration to the Claude add-ins, which run on Google Cloud Vertex AI. He has been asked to turn on trace export, preferably without touching the manifest.

That service is a bootstrap endpoint, one of the channels through which direct-provider deployments of Claude for M365 (the Claude add-ins for Excel, PowerPoint, Word, and Outlook on Bedrock, Vertex AI, Foundry, or a gateway) configure a custom OpenTelemetry collector. Caleb includes the keys in the JSON body that the endpoint returns:

```json
{
  "otlp_endpoint": "https://otel-collector.example.com",
  "otlp_headers": "Authorization=Bearer <token>"
}
```

Here `otlp_endpoint` is the collector's base URL, without `/v1/traces`, and `otlp_headers` carries optional authentication headers. Values in this response override the same parameters in the manifest URL.